Forty customers marked, three still waiting, and Anthropic has just changed its list: only the three need the freshly downloaded file. A Claude Platform company offering zero data retention (ZDR) leaves the forty user profiles alone, since neither publishing a version nor retiring one alters an existing mark. That mark is the `efs_edc_20261119` entry recording that an end customer is eligible, set through the `platform-efs-attestation-2026-11-05` beta, and the file is the newest version of the ZDR eligibility list.